# Holding 1M-context models to 200K in Claude Code

Claude Code can keep a session on a 1M-context model inside a smaller window. Setting `CLAUDE_CODE_DISABLE_1M_CONTEXT=1` normally makes auto-compaction, which compacts a conversation at a threshold, hold such sessions to 200K. For each model that Claude Code recognizes as having a native 1M window, it applies that limit without further setup. For a model ID it doesn't recognize, it compacts at the window it assumes for that ID.

Other configuration can defeat this. When no compaction threshold caps the session at or below 200K, the conversation can grow past it, and Claude Code warns:

```text
CLAUDE_CODE_DISABLE_1M_CONTEXT is set, but the 200K limit isn't enforced for <model>, so this session can grow past it. To enforce it, set CLAUDE_CODE_AUTO_COMPACT_WINDOW=200000 (or the autoCompactWindow setting).
```

Two situations produce the warning. In the first, the model ID is unrecognized, as with an LLM gateway alias, and the user has also set `CLAUDE_CODE_DISABLE_UNKNOWN_MODEL_WINDOW_ENFORCEMENT=1` or lifted the assumed window above 200K with `CLAUDE_CODE_MAX_CONTEXT_TOKENS`. Here `claude update` can help, since a version that recognizes the ID as a 1M-context model enforces the limit by itself. In the second, a `context-1m` beta requested through `ANTHROPIC_BETAS` or the `--betas` flag keeps asking the API for the 1M window on a model that accepts that beta, and nothing compacts the session at 200K.

The remedy depends on intent. To restore the cap, set `CLAUDE_CODE_AUTO_COMPACT_WINDOW=200000`, or set `autoCompactWindow` to `200000`. To let the session use the model's full window, unset `CLAUDE_CODE_DISABLE_1M_CONTEXT`.